**Q: What does `requires_action` mean on an idle event?**

*Logging `event.StopReason.Type` from a Claude Managed Agents session in Go, and I sometimes see `requires_action`. Do I treat it like any other stop?*

Treat it as the one idle case where you stay in the loop. The stop reason `requires_action` means the session is waiting on your code, so the program must keep streaming. With the Anthropic Go SDK, leave the loop on `anthropic.BetaManagedAgentsSessionStatusIdleEvent` only when the stop reason is something else:

```go
events:
for stream.Next() {
    switch event := stream.Current().AsAny().(type) {
    case anthropic.BetaManagedAgentsSessionStatusIdleEvent:
        if event.StopReason.Type != "requires_action" {
            break events
        }
    }
}
```

The stream comes from `client.Beta.Sessions.Events.StreamEvents`. If a tool call is paused for your approval, answer it at its own event by sending a tool confirmation while the loop continues.